**Reproducing Claude.ai's PDF upload in your own application**

People using Claude.ai can upload a PDF and work with it in conversation. To give an application built on the Claude API the same ability, the developer passes the PDF to the model inside a message, alongside the question about it. The piece of the message that holds the file is the PDF document block, a content block whose `"type"` is `"document"`. In Python, where `base64_string` is the base64-encoded PDF and `prompt` is the question:

```python
messages = [
    {
        "role": "user",
        "content": [
            {"type": "document", "source": {"type": "base64", "media_type": "application/pdf", "data": base64_string}},
            {"type": "text", "text": prompt}
        ]
    }
]
```